What lands in Claude's context window after it uses a bundled file depends on the kind of file. In one case the contents themselves arrive, because Claude read the file. In the other case nothing but the output arrives, because Claude executed the file through bash and its code stayed outside. For Agent Skills on Claude Platform, the first case describes reference files like `datasources.md`, and the second describes scripts like `extract_fields.py`.